**Organization domain lists for web fetch**

The allowed or blocked domains that an organization sets for web fetch in the Claude Console apply to `web_fetch` inside Claude Managed Agents sessions (beta header `managed-agents-2026-04-01`). A requested URL has to pass the organization's list and also the agent's per-tool lists. The check extends to any URL that a redirect leads to. When any one of these lists excludes a URL, the `web_fetch` call returns an error result to the agent.